Statically typed SDKs for the Claude API share a naming pattern for the tool that lets Claude view, create and edit files. Its raw JSON declaration is `{"type": "text_editor_20250728", "name": "str_replace_based_edit_tool"}`, with no input schema. Java provides a typed builder for that text editor tool, so the declaration does not have to be written by hand. The builder is found in `com.anthropic.models.messages` and is called `ToolTextEditor20250728`.